After switching an integration to Claude Mythos 5.2 or Claude Sonnet 5.5, a developer may see this 400 message from the Claude API:

```
tool_choice: type "tool" and "any" are not supported for this model.
```

It can show up on ordinary requests, on token counting with `count_tokens`, and on Batches alike. The cause is forced tool use, which these models (along with Claude Fable 5.1 and 5.2, Claude Mythos 5.1, Claude Opus 5.5 and 5.6, and Claude Sonnet 5.6) refuse: the request has `tool_choice` set to `{"type": "any"}` or `{"type": "tool", "name": "..."}`.